**Case study: three attempts at a certificate chain for a Claude Enterprise MCP tunnel**

In this hypothetical case, an operator issues the server certificate for an MCP tunnel in Claude Enterprise and needs three tries to meet the requirements.

**First attempt.** The operator uploads an intermediate certificate authority (CA) as the tunnel's only CA. No error appears, yet each request fails. An intermediate misses the type requirement, which calls for a private, self-signed root. The other kind of CA that misses it, a publicly trusted root, would have behaved differently, because Anthropic refuses it.

**Second attempt.** The operator creates a private root dedicated to the tunnel and adds it. Out of habit, the operator has the root sign a new intermediate, and the intermediate signs the server certificate. This arrangement breaks the issuer rule. The server certificate must be signed directly by a CA that is active on the tunnel, meaning one that was added and is neither revoked nor expired.

**Third attempt.** The root now signs the server certificate itself. Having seen that a successful upload doesn't prove a CA meets every requirement, the operator inspects both certificates, including these three extensions:

| Certificate | Extension | Needed |
| --- | --- | --- |
| CA | `KeyUsage` | Includes `keyCertSign` |
| CA | `SubjectKeyIdentifier` | Present |
| Server | `AuthorityKeyIdentifier` | Present and matches the CA's `SubjectKeyIdentifier` |

The identifiers match, and the signing root is active, so the issuer rule is met. The operator notes that the rule depends on the root's state: if that root is revoked or expires, a server certificate it signed no longer has an active issuer.